A pass or a failure is what you learn after clicking **Verify** beside an AWS KMS key on Claude Platform. Should the check fail, the Troubleshoot CMEK guidance (CMEK stands for customer-managed encryption keys) covers how to fix it, and the Claude Console labels that outcome **Connection failed**. When the check succeeds, the word displayed is **Connected**.